**`trust_grants`, `external_id` and `external_user_onboarded_at` removed from beta user profiles**

Version 2.19.0 of the Anthropic Go SDK (2026-12-07) removed `trust_grants` and its type, `external_id` and `external_user_onboarded_at` from the beta user profiles resource. Code that used them has to move to the replacement names:

```text
trust_grants                -> programs
external_id                 -> external_user_details.reference_id
external_user_onboarded_at  -> external_user_details.onboarded_at
```

Two of the three replacements sit inside `external_user_details`.